**Questions and answers: the two versions of `situate_context`**

The Claude Cookbook contextual retrieval guide (September 13, 2024) uses the Anthropic Python SDK to produce a situating context, a brief note on what a chunk holds and where it sits in its document. It defines `situate_context` twice, once as a standalone function and once as a method of the `ContextualVectorDB` class.

*What goes in?*
Both versions take `doc`, the content of a full document, and `chunk`, the content of one chunk.

*What does the standalone function return?*
It returns the whole Messages API response, and the caller pulls out the text:

```python
response = situate_context(doc_content, chunk_content)
print(f"Situated context: {response.content[0].text}")
```

*How does the class method differ?*
It hands back the text and the usage object as a pair, which the class uses for its token totals:

```python
return response.content[0].text, response.usage
```

Its `messages.create` call sets `max_tokens=1000` and `temperature=0.0`. It also sends `extra_headers={"anthropic-beta": "prompt-caching-2024-07-31"}`, the beta header this 2024 tutorial used. The standalone function sets `max_tokens=1024` and passes no extra header.

*What instruction accompanies the chunk?*
The wording is identical in both. It opens with "Here is the chunk we want to situate within the whole document", presents the chunk in `<chunk>` tags, and closes with: "Please give a short succinct context to situate this chunk within the overall document for the purposes of improving search retrieval of the chunk. Answer only with the succinct context and nothing else."